Nadia inherited a Claude Code mod, an add-on with hooks, from a teammate. It contains a hand-made delay of a few seconds between pop-up notices, with a comment pointing to an old debug log line:

```text
within 2000ms of the last; dropped
```

That line belongs to older releases. Before v2.1.290, Claude Code dropped a toast (a short notice raised with `$.ui.toast`) when it came within two seconds of the last one shown for the same mod, and it logged the drop in those words.

Anyone seeing that line is on a release before v2.1.290. Rapid toasts can still be lost on later releases for other reasons: in the classic renderer a mod's newer toast can replace an older one, and fullscreen rendering draws at most three at a time. Nadia can put related messages in one toast.